The five decisions of a Claude Enterprise rollout are Structure & Identity, Access, Governance, Spend, and Visibility. Every enterprise rollout answers these same five questions, and they should be made in that sequence because each decision scopes the ones after it. Structure & Identity defines organizations and groups, Access sets what each group reaches, Governance covers building and sharing customizations, Spend places caps, and Visibility covers measurement and data retention.